**Decision guide: when an agent project can skip some infrastructure**

Anthropic's article "Don't let infrastructure slow down your agent build" (Alexander Bricken, December 14, 2026) describes a stack for enterprise agents that includes an MCP gateway, a runtime, an observability platform and an evaluation harness. It also says that this stack isn't always critical, and gives four cases where a team might not ask for everything up front.

**Are you still deciding whether the use case is worth it?** Build the prototype on mock data and show it as quickly as possible. The article generally recommends this in all instances, on the grounds that "Claude is very good at working backwards from prototypes" (it names no particular model version) and that a live demo that looks real will persuade teams more than any architecture diagram.

**Is the task a single model call with no tools?** A spreadsheet of inputs and expected outputs and a short script are enough, because there is no environment to isolate.

**Does the agent only read static documents?** For work over static data, Anthropic recommends one of its agentic products, like Claude Code.

**Are you looking for an early win?** Scheduled tasks in Claude.ai or other simple workflows and agents can achieve a lot. The full infrastructure isn't needed when the goal is quick results and the security and compliance risks are low.

Behind these cases is a recommendation to prioritize value over building a holistic system that covers all use cases. On one engagement, a customer asked Anthropic for help with agent platform infrastructure. The two agreed to pick a few real agent use cases first, and to use those to decide and validate the platform work.